**I'm new to this, and "returns only what it needs" sounds abstract to me. Is there a concrete example of what Code Mode in Claude Code does?**

Anthropic's changelog entry of November 12, 2026 gives one involving Slack. Suppose you ask Claude how many messages are in a Slack thread. With Code Mode, Claude gets back a number instead of the whole thread. Code Mode is an experimental opt-in in Claude Code in which Claude writes JavaScript that calls your tools and returns just the part of the output that Claude has to read. For a question about a message count, that part is the count, so the text of the messages doesn't have to come back to Claude.